`SPIFFE_ENDPOINT_SOCKET` must be set before you check JWT-SVID (SPIFFE identity token) claims in an Idira Secure Workload Access (SWA) setup that uses a token provider for the Claude API. This Python example uses py-spiffe to fetch a token and base64url-decode its payload:

```python
import base64, json
from spiffe import JwtSource

with JwtSource() as source:
    svid = source.fetch_svid(audience={"https://api.anthropic.com"})
payload = svid.token.split(".")[1]
claims = json.loads(base64.urlsafe_b64decode(payload + "=" * (-len(payload) % 4)))
print("iss:", claims["iss"])
print("sub:", claims["sub"])
```

SWA issues nothing to a debug container or host shell that your node group's policy doesn't match.